`content.type` on an `advisor_tool_result` block tells a failed call apart from a successful one in the Claude API's beta advisor tool, through which an executor model consults a stronger advisor model. A failure sets it to `advisor_tool_result_error`, and the neighboring `error_code` field gives the reason:

```json
{
  "type": "advisor_tool_result",
  "tool_use_id": "srvtoolu_abc123",
  "content": {
    "type": "advisor_tool_result_error",
    "error_code": "overloaded"
  }
}
```

In this block the reason is `overloaded`, which means that the advisor sub-inference hit capacity limits.